The reschedule proposal produced by the daily-production-report skill in Anthropic's Claude for Manufacturing plugin is drafted for the scheduler and is never applied to any system. Under the heading "Never applied," the skill's reference file `reschedule-scope.md` states that the skill writes nothing to a system of record. It sums up the skill's role in three verbs: "It reports, prices, and proposes."